A plan or a course correction from a more capable model can reach a faster model in the middle of its generation. In this arrangement on Claude Platform, the faster model acts as the executor and consults the stronger model, which acts as its advisor. The feature that makes this mid-generation consultation possible is named the advisor tool.